**Questions and answers: "The 4D Framework" in AI Fluency for Creative Work**

**What does AI Fluency mean?**
In Anthropic's AI Fluency Framework, a fluent person interacts with AI systems in ways that are effective, efficient, ethical, and safe.

**What are the four Ds?**
They are Delegation, Description, Discernment, and Diligence, the interlocking competencies of the AI Fluency Framework, also known as the 4D Framework. They form an inner loop (Description and Discernment) and an outer loop (Delegation and Diligence), together called the Two Nested Loops.

**How does this Claude Academy course apply the loops?**
AI Fluency for Creative Work uses them differently. Learners articulate their own practice with the inner loop and decide on AI's role in that practice with the outer loop.

**I took AI Fluency: Framework and Foundations. Can I skip this lesson?**
You are welcome to skim the video, which you will recognize. The exercise is still recommended, even if you skip the video entirely. It is new, it is specific to creative practice, and the following lessons build directly on it.

**Who is Maya?**
Maya is the creator featured in "The Loops in Motion", Part I of the lesson's exercises. As she develops a mini-comic, you step through six moments, name the competency that each one shows, and see how the inner and outer loops nest.

**What does the lesson reflection ask?**
It asks you to look at a collaboration of your own and say which loop you run more deliberately and which one mostly runs on instinct.